**We're small and have no MDM policy for Claude Code. Can I still control Claude Desktop's SSH sessions?**

Yes. On a computer with no mobile device management (MDM) policy for Claude Code, put the SSH settings keys in the managed settings file instead. On macOS, that file is `/Library/Application Support/ClaudeCode/managed-settings.json`. It can hold `sshConfigs` for saved SSH connections, `sshHostAllowlist` for approved hosts, and `disableDesktopLocalSessions` for turning off local sessions. For example:

```json
{
  "sshHostAllowlist": ["*.devboxes.example.com", "bastion.example.com"]
}
```

The keys need to be on each user's computer. This setup is for users who sign in to Claude Desktop with a Claude account; with a third-party provider, read the third-party SSH guide first.